**Shell access, a shared repository, and no guardrails in the prompt**

A seed-catalog company is about to give a Claude Opus 4.6 coding agent terminal access to a repository that five people share. The lead is happy for it to edit code freely but wants to be asked before anything permanent happens.

Without guidance, Claude Opus 4.6 might take actions that are difficult to reverse or that affect shared systems, such as deleting files, force-pushing, or posting to external services. To get confirmation first, the lead adds this to the prompt:

```text
Consider the reversibility and potential impact of your actions. You are encouraged to
take local, reversible actions like editing files or running tests, but for actions that
are hard to reverse, affect shared systems, or could be destructive, ask the user before
proceeding.
```

The wording encourages local, reversible work and reserves questions for destructive, hard-to-reverse or shared-system actions.